**Q: I'm new to building with Claude. Is Anthropic going to give developers any help with AI-content transparency, like details on how the marking works?**

Yes, that's the stated plan. Anthropic says its goal is to support people who deploy Claude in their own products in meeting their own transparency obligations, consistent with its commitments under the EU Code of Practice on Transparency of AI-Generated Content. It also says it will share technical guidance on its marking and detection approach as that guidance becomes available. Marking here means watermarks embedded in text and Content Credentials (C2PA) metadata attached to files, and detection means checking content for those marks. You should still independently assess what Article 50 of the EU AI Act requires of your products and services.